**Planning for the branch where the token is not accepted**

Retry logic that assumes every credit token will be accepted is missing a branch, since the Claude API may reject the token. The missing branch should fall back to simpler retries, one step at a time, without causing server tools to run a second time. The kind of retry that carries such a token is the fallback credit retry, and Claude Platform's example for its failure case is "Recovering from a rejected fallback credit retry."